# How to Test a Claude Code Plugin Agent

Skipping testing is one of the mistakes that the plugin-dev toolkit's agent-development skill (`anthropics/claude-plugins-official`) warns against. The skill divides testing into two checks: whether the agent, an autonomous subprocess defined in a Markdown file, triggers correctly, and whether its system prompt is complete.

**Before testing, review the description.** The `description` field defines when Claude should trigger the agent. The skill requires it to be 10-5,000 characters and to include triggering conditions and examples, and it calls 200-1,000 characters with 2-4 examples best. It recommends naming 2-4 trigger scenarios in prose there and placing the detailed worked scenarios, as prose bullets, in a "When to invoke" section of the body. Generic descriptions without trigger scenarios are to be avoided.

**Test triggering.**

1. Write the agent with specific triggering examples.
2. Use phrasing similar to those examples in the test.
3. Check that Claude loads the agent.
4. Verify that the agent provides the expected functionality.

**Test the system prompt.**

1. Give the agent a typical task.
2. Check that it follows the process steps.
3. Verify that the output format is correct.
4. Test the edge cases mentioned in the prompt.
5. Confirm that the quality standards are met.

**Look over the remaining settings.** The skill advises using `inherit` for the model unless there is a specific need, and choosing tools by least privilege, meaning the minimum the agent needs. It also warns against granting unnecessary tool access and against giving all agents the same color.